Requests still going out without an end customer's `uprof_` ID after Claude Code generated the attribution code for you? That is the expected starting state. The new code doesn't begin sending user profile IDs by itself; it waits for you to switch on a particular setting. To find which one, read the report that the `/claude-api user-profiles` subcommand gives at the end of its run.